A retail analyst holds a set of shelf photos in which every product has been marked by hand. He wants to run an existing model over the photos and then measure how closely its output matches the hand-made marks.

The model skills of the FiftyOne plugin, found in the Claude plugin marketplace, cover both steps. They run Zoo models for detection, classification and segmentation, and then evaluate the results with mAP, precision, recall and confusion matrices. Two of the plugin's example prompts fit the analyst's sequence:

```
Run object detection on my dataset using a Zoo model
Evaluate my model predictions against ground truth
```

His hand-made marks serve as the ground truth in the second request. The plugin works with FiftyOne, the open-source platform by Voxel51, and needs the FiftyOne MCP Server (`fiftyone-mcp`) running for dataset operations.